A Business Associate Agreement (BAA) with Anthropic does not cover Enterprise Frontier Safeguards (EFS), the beta that provides Zero Data Retention through customer-owned storage. EFS is also not a HIPAA-eligible service. The practical rule for developers on Claude is therefore strict: protected health information (PHI) must not be sent to any workspace that uses EFS, and workloads containing PHI have to run somewhere other than an EFS workspace.